**Q: I run a heating and cooling company, and I've always figured comparing my October ads to my July ads is unfair. Does the ad-manager skill in Anthropic's Small Business plugin see it that way too?**

A: Yes. The skill's diagnostics reference says seasonality matters more than owners expect, and its example is your trade: "An HVAC account in a July heat wave is not the same account in October." Because of that, it tells Claude to compare ad results to the same weeks last year when that data exists. When the account has no data from last year, the instruction is for Claude to say so.